Mechanics at an aircraft-parts supplier ask a Claude API assistant for a single torque value or last quarter's defect count. Its lookup tool returns the whole maintenance manual, and the defect log arrives as thousands of spreadsheet rows pasted into the request.

Making access efficient fixes both. For the manual, the developer rewrites the tool to return only the page or the fields a task needs, which keeps the rest of the long document out of Claude's context. For the defect log, which is tabular data, code execution lets Claude query the file in a sandbox.

Less uncached input means less added to time to first token. These changes can also add a call or tokens elsewhere, and the model may spend turns fetching what it used to read inline, so the eval decides which to keep. Edits to `tools` go in between conversations.